**Q: Learning Commons for Claude only handles a handful of big states' standards, right?**

No, the coverage is wider than that. The Claude marketplace listing for Learning Commons says that connecting it to Claude lets you align with "all 50 states' academic standards."

Alignment is one of three things the listing describes. The second is breaking a standard into granular learning components, meaning the smaller pieces that a standard is made of. The third is tracing learning progressions, which show how learning builds across standards. The plugin's stated scope is K-12 standards, skills, and learning progressions, so the 50-state coverage refers to K-12 academic standards.